An IT administrator at a manufacturing company was asked to give the sales staff a way to work with their deals inside Claude. He pictured one setup ticket per team, and he did not want the tool to appear for engineering or finance.

Setup for Salesforce in Claude, the plugin built with Salesforce and announced in beta on September 15, 2026, happens at the organization level. Admins connect Salesforce once for the organization and then choose which groups get the plugin. He can make the single connection, select the sales groups, and leave the other groups out. This assumes that his company is on a paid plan and that Salesforce has approved it through its beta sign-up, since the beta is limited to such organizations.